A data engineer at a retail chain tries to have Claude recheck a build on a repeating basis from a Code session, using the `/loop` command, and nothing recurring gets set up. His list of scheduled tasks has mostly vanished too, apart from two old entries that never run.

These symptoms match an administrator setting `scheduledTasksEnabled` to `false` in Claude Desktop on 3P. With that value, no scheduled task starts in either tab, and Code hides its list of scheduled tasks. Tasks saved on the device are the exception: they stay listed until the user deletes them, which explains the two leftovers. Code sessions also start without Claude Code's in-session scheduling tools, so `/loop` cannot schedule recurring work.

The key is always applied, so his own Claude Code settings cannot override it. He needs the administrator to change it.